On direct Anthropic API and Claude Platform on AWS connections, Claude Code runs a byte-level idle watchdog by default to close streams that stall. The same default covers streaming responses from a gateway reached through `ANTHROPIC_BASE_URL` or `ANTHROPIC_AWS_BASE_URL`. To force this watchdog off or on, set `CLAUDE_ENABLE_BYTE_WATCHDOG` to `0` or `1` respectively. Forcing it off also removes the first-byte deadline, the limit on waiting for the first response byte of a streaming request, wherever that deadline runs.

```bash
export CLAUDE_ENABLE_BYTE_WATCHDOG=0
claude
```